The `file` block of the `anthropic_skill` resource, in the Anthropic Terraform provider, declares one file in a Claude skill. Its schema type is Block Set. All files go in one top-level directory, with `SKILL.md` at the root of that directory. Every file must be declared, because a new version of the skill contains only the files declared in the configuration.

```terraform
file {
  path    = "sql-style/conventions.md"
  content = "- lowercase keywords\n- one clause per line\n- prefer CTEs\n"
}
```